**We committed the example dev container to all our repos, so developers can only use Claude Code inside it now. Correct?**

That's a mistaken assumption. Committing the example dev container from the claude-code repository does standardize the environment across your team, giving everyone the same editor-managed Docker container definition. It remains a convention, though, and not an enforcement boundary, since Claude Code does not require a container in order to run.

If developers must be unable to run Claude Code outside the dev container, enforce that with your organization's device management or software allowlisting tools. The built-in Bash sandbox is the only approach that Claude Code enforces on its own, through managed settings.